**Signing in to an LLM gateway with a company account**

A developer whose organization has set up company sign-in for its LLM gateway (Claude Code v2.1.347 or later) has two ways to start authenticating in Claude Code: press Enter when the sign-in screen is showing, or run `/login` from within a session. The account to use is the developer's company account. Two cues say this step is needed, the screen titled **Sign in to your organization's gateway** and the message `You are not signed in to your organization's gateway`.